**If our pipeline reapplies the same Claude Desktop configuration on every run, won't the version number climb each time? Also, do I need a second request to see what was saved?**

No on both counts. When you read the Claude Desktop configuration through the Admin API, build the write body from it, and send that body unedited to `/v1/organizations/desktop_config`, no new version is created. The `version` integer increases when the configuration changes, and an unedited document is not a change. A successful write also returns the stored document, so your pipeline can inspect the response directly. Remember that the body still has to omit `version`, `checksum`, and `updated_at`, which a write rejects with `400`.